Most unknowns first and summaries last is the writing order Claude is told to recommend when helping someone draft a document piece by piece. In a spec the most uncertain part is typically the technical approach, while in a decision doc it is usually the core proposal. This ordering guidance comes from Stage 2, "Refinement & Structure", of the doc-coauthoring skill, one of the instruction folders in Anthropic's anthropics/skills repository on GitHub.